A team running a tax-preparation assistant on Claude Sonnet 4.6 recently stopped giving Claude a fixed allowance of reasoning tokens and let the model decide when to reason. Their evaluation scores dropped on a few tricky returns, and they want the old behavior back while they investigate.

Claude Sonnet 4.6 and Claude Opus 4.6 both allow this rollback. The fixed allowance is extended thinking, which is deprecated on these two models, though requests using it still work. To leave adaptive thinking, set `thinking.type` to `"enabled"` again and restore `budget_tokens`. With the Anthropic Python SDK:

```python
import anthropic

client = anthropic.Anthropic()

response = client.messages.create(
    model="claude-sonnet-4-6",
    max_tokens=16000,
    thinking={"type": "enabled", "budget_tokens": 10000},
    messages=[{"role": "user", "content": "Which deductions apply to a home office?"}],
)
```

The team should make the switch between turns and expect the next request to miss the prompt cache.